**Making every scheduled post a signal**

A daily check can be arranged so that its appearance in the channel always indicates an item worth examining. The way to get there is to let it skip the days with nothing to flag. In Claude Tag you ask for that in the message that schedules the work, by telling Claude to post nothing whenever nothing needs attention. The routine, as Claude Tag calls such scheduled work, then remains silent through quiet days.